Before a specialty-coffee newsletter goes out, its editor wants the claims about harvests and prices checked at their original pages. A low-cost helper collects the material, and the developer is deciding whether the agent in charge needs any browsing ability of its own.

It does. In the two-tier research setup for Claude Managed Agents (beta), a worker on `claude-haiku-5-5` does the bulk reading, and a lead on `claude-opus-5-6` keeps verification and the final synthesis. Each agent runs with the tools in its own config, so the lead has its own web tools enabled explicitly in order to verify sources itself. With the Python SDK, the lead's `client.beta.agents.create(...)` call takes:

```python
tools=[{"type": "agent_toolset_20260401",
        "default_config": {"permission_policy": {"type": "auto"}},
        "configs": [{"name": n, "enabled": True} for n in ("web_fetch", "web_search")]}]
```

Unlike the read-only worker's config, this `default_config` does not set `"enabled": False`.